# Design note: a Claude Code plugin for long-running build triage

**Goal.** A team plans a plugin containing an agent that investigates failing builds, an MCP (Model Context Protocol) server and several hooks, which are handlers tied to session events. The design requires Claude Code 2.1.78 (March 17, 2026) or later.

**State.** The list of known flaky tests has to outlast plugin updates, so it is stored under `${CLAUDE_PLUGIN_DATA}`. Release 2.1.78 added that variable for persistent plugin state, and `/plugin uninstall` asks before deleting it.

**Agent configuration.** The triage agent sets `effort`, `maxTurns` and `disallowedTools` in its frontmatter. Agents shipped inside plugins gained support for these three fields in 2.1.78.

**Mid-task input.** When the server needs to know which build to examine, it uses MCP elicitation, added in 2.1.76 (March 14, 2026). The server requests structured input, and the user sees an interactive dialog with form fields or a browser URL. The `Elicitation` and `ElicitationResult` hooks from that release remain available if the team later wants to intercept or override a response before it goes back.

**Lifecycle events.** A `StopFailure` hook records turns that end on an API error, for example a rate limit or an auth failure; the event was introduced in 2.1.78. A `PostCompact` hook, introduced in 2.1.76, logs each completed compaction.

**Constraint on output.** Builds run as background bash tasks. Version 2.1.77 (March 17, 2026) began killing such tasks when output passed 5GB, to stop runaway processes from filling the disk, so verbose build logging stays off.